Control and portability are the reasons to choose one particular method of giving Claude lasting context. With it, the contents are precisely what the user placed there, and they can be passed to others or moved to a different tool. The user must keep them current, however. The method is a folder of files that Claude can open, the user-managed alternative to Claude's memory.